Binder Gauntlet, the de novo miniprotein binder skill in Anthropic's anthropics/life-sciences repository, begins the charge checks of its developability reference with pI (isoelectric point) and net charge at pH 7.4. These are computed with biopython ProtParam, or with Henderson–Hasselbalch and standard pKas. The His count is reported both overall and at the interface, because binding can be pH-sensitive and tumour and endosomal pH are acidic.